A librarian who maintains a small catalog tool wants each person installing it to fill in a short form, including how many results a query should return. She needs to know the minimum each question on that form must specify.

Her tool is distributed as an MCPB bundle, a local MCP server packaged with its runtime. In the v0.4 manifest, each entry in the `user_config` block defines one install-time setting, and three properties are required. `type` is one of `"string"`, `"number"`, `"boolean"`, `"directory"` or `"file"`. `title` is the form label. `description` is the help text shown under the input.

```json
"user_config": {
  "maxResults": {
    "type": "number",
    "title": "Max results",
    "description": "Maximum items returned per query."
  }
}
```

All other properties of an entry, such as `default` or `required`, are optional.